# `SendMessage` and user authority between Claude Code sessions

`SendMessage` relays messages between Claude sessions in Claude Code. Version 2.1.166 (June 6, 2026) hardened this cross-session messaging: a message relayed from another Claude session no longer carried the user's authority. As a result, the receiving session refused relayed permission requests, and auto mode blocked them too.